**Q: Checking my understanding: when data-consolidate suggests a key fix, the affected rows stay unjoined until I approve it?**

Correct. The `data-consolidate` skill in the Claude for Manufacturing plugin leaves the rows that a proposed fix would join unjoined until the fix is approved. In the meantime they carry this status:

```
join_status: proposed_normalization
```

Only a yes from the user turns that value into `normalized`. The separate status exists for the skills further down the line, which read the consolidated dataset by default. A downstream skill that looks at `join_status` alone must never take a proposal for a join, and giving unapproved rows their own value keeps the two cases apart in the data itself.